Removing the top and right border lines (spines) from a matplotlib plot, tightening the layout and saving with `dpi=150` and `bbox_inches='tight'` takes four statements:

```python
ax.spines['top'].set_visible(False)
ax.spines['right'].set_visible(False)

plt.tight_layout()
plt.savefig('bar_chart.png', dpi=150, bbox_inches='tight')
```

These steps recur, each time with a different file name, in the line chart, bar chart and histogram patterns of the data-visualization skill, which is part of the Data Analyst plugin in Anthropic's anthropics/knowledge-work-plugins repository.